Engineers at a smart-lock maker use a vendor's Claude-based coding assistant, and the vendor's email mentions that some models keep data unless the customer applies to Anthropic. The same company belongs to Anthropic's Cyber Verification Program, so its lead developer wonders whether an approval would apply to that work as well.

The models in question are Covered Models, the Claude models that require data retention. After Anthropic approves an application from the vendor's link, they can run under the vendor's Legacy zero data retention (Legacy ZDR) for the company's internal use. This data retention exemption holds only when the vendor has Legacy ZDR and has finished its own steps with Anthropic.

Cyber Verification Program requests fall outside the exemption. That program can still be combined with Enterprise Frontier Safeguards (EFS, in beta), which is a separate matter from the exemption.